A snowplow-dispatch company is rewriting its provisioning worker from Python to Go. The worker sets up stored logins for a route agent, and a literal translation of the method names does not compile.

The stored logins are Claude Managed Agents (beta) credentials, kept in vaults. Python and TypeScript use identical names: vaults are at `client.beta.vaults` and credentials at `client.beta.vaults.credentials`, and both have `create`, `retrieve`, `update`, `list`, `delete` and `archive`. Go places vaults at `client.Beta.Vaults` and renames two verbs:

| Python / TypeScript (`client.beta.vaults`) | Go (`client.Beta.Vaults`) |
| --- | --- |
| `create` | `New` |
| `retrieve` | `Get` |
| `update` | `Update` |
| `list` | `List` |
| `delete` | `Delete` |
| `archive` | `Archive` |

The old `client.beta.vaults.create` therefore becomes `client.Beta.Vaults.New`, and `client.beta.vaults.retrieve` becomes `client.Beta.Vaults.Get`.